An agency's coding agent handles long engineering tasks on a cheap setting and keeps falling short. One design to test is the advisor pattern: the working model, called the executor, does the task and consults a second model for advice.

Anthropic measured this on DeepSWE, a benchmark of 113 original long-horizon coding tasks across five languages with program-based verifiers. A low-effort Claude Sonnet 5 executor with an advisor scored 23 points above the same executor alone. Pairings ran twice each, on August 7, 2026, with advisor tokens metered per request.

One condition matters when reusing the number. These runs used a client-side advisor loop, meaning the consultation was handled on the client, rather than Claude Platform's advisor tool; the accounting was identical. The agency should measure the gain on its own tasks and count advisor tokens in the cost per task.